**Will fewer prompts undo the blocks already in place?**

Mei leads a backend team and has rules that forbid Claude from running a deployment command. She wants fewer approval interruptions, but worries that changing the permission mode would let that command through.

Claude Code's auto mode fits. In auto mode, a classifier model reviews actions before they run and blocks the ones it rejects. Her existing protection remains, because a call that a deny rule blocks stays blocked in every permission mode, auto included.

Her team's sessions run in a self-hosted environment (public beta on Team and Enterprise plans), so the operator can start them in auto mode from the wrapper script, until a client sets a mode:

```bash
#!/bin/bash
exec "$CLAUDE_RUNNER_CLAUDE_BIN" "$@" --permission-mode auto
```

This should be pinned only where session containers have default-deny network egress and the rest of the hardening, since routine calls run without a human in the loop.